The head of data at an apparel brand knows her colleagues will abandon an AI analytics tool after a few wrong totals, and she wants to know how another company picked a model it could trust. Anthropic's retail guide describes L'Oréal's route. L'Oréal needed AI capable of math, coding and SQL generation (writing database queries) for complex financial and analytical tasks, while maintaining the accuracy critical for building user trust. It selected Claude through rigorous auto-evaluation testing. According to the guide, that testing demonstrated superiority across multiple use cases, particularly for complex analytical tasks. L'Oréal then placed Claude at the center of its multi-agent analytics system.